**`claude-fable-5-1` and `claude-fable-5-2`: who reads whose thinking blocks**

`claude-fable-5-2` reads thinking blocks, the reasoning carried in a conversation, that `claude-fable-5-1` produced. An upgraded conversation therefore keeps its earlier reasoning. `claude-fable-5-1` can't read blocks from `claude-fable-5-2`. When a conversation goes back to the older model, the API drops the blocks that it can't read. The request succeeds, the dropped input tokens aren't billed, and Claude Fable 5.1 works without that reasoning.